The root script that copies secrets into files for Claude Code's self-hosted Agent Proxy must sign in to the secret manager as the VM's own identity. This script is used for secret managers other than AWS Secrets Manager and Google Cloud Secret Manager. The VM identity may read the secrets that the script copies and no others. Grant it no further permissions, because any process running on that VM is able to use the same identity.